**Holding the name: which Claude Code plugin copy runs hooks**

"Holding the name" describes the copy whose hooks run when two enabled Claude Code plugins from different marketplaces have the same manifest name. Managed settings, the settings your organization controls, decide first: a copy that they turn on holds the name. When managed settings turn on neither copy, load order decides, and the name goes to whichever copy Claude Code loads first. The other copy's hooks are left out.